**Troubleshooting guide: symptoms after moving to Claude Code 2.1.353**

**Your proxy returns 401.** Check whether you use `ANTHROPIC_AUTH_TOKEN` together with a custom `ANTHROPIC_BASE_URL`. In that setup, version 2.1.353 lets only three things set `x-api-key`: the `ANTHROPIC_API_KEY` variable, `apiKeyHelper` or a custom header. Set one of them.

**Signing in from VS Code produced no API key.** On most setups, "Anthropic Console" no longer creates a key. Pick "Anthropic Console (API key)" to get one. The extension also added `/plugin install <plugin>@<marketplace>` and `/plugin install <plugin> --marketplace <source>`, which lead to that plugin's install step.

**Git reads fail on the self-hosted runner.** This is a breaking change for reads without workspace trust. They fail on a split index, which `git update-index --no-split-index` undoes, and they won't search submodules.

**Claude in Chrome is unavailable.** Run `claude doctor`, Claude Code's diagnostic command. Its Claude in Chrome section shows whether your organization's policy disables the feature and names the policy key.

**Your sandbox setting seems ignored.** On macOS and Linux, `claude doctor` warns when a managed `sandbox.enabled: false` turns off your own sandbox setting. It also flags Windows-style sandbox paths in your own settings.

**A native install didn't follow its channel backward.** From January 6, 2027, this is intended whenever the release channel moves back to a release before 2.1.353: the install keeps its version. Running `claude install <version>` still installs the older release.